**A whole exchange in one prompt string**

One string carries the entire prompt when the Claude Cookbook recipe "Retrieval-augmented generation using Pinecone" (Python, February 18, 2024) calls the older claude-2.1 model through `client.completions.create`. Inside that string, text markers separate the user's part from Claude's part. The user's instructions open the string after two newlines and the word Human, and a final turn labeled Assistant closes it. Written out, the markers are `\n\nHuman:` and `\n\nAssistant:`, as in the recipe's keyword prompt.

```python
def create_keyword_prompt(question):
    return f"""\n\nHuman: Given a question, generate a list of 5 very diverse search keywords that can be used to search for products on Amazon.
The question is: {question}
Output your keywords as a JSON that has one property "keywords" that is a list of strings. Only output valid JSON.\n\nAssistant:{{"""
```